Sofia's event-budget bot runs its arithmetic when Claude asks, and then pastes "the answer is 3689734" into an ordinary chat message. She wants a proper way to hand the number back, tied to the request that produced it. The Claude API has a content block for this, `tool_result`.

The Claude Cookbook calculator recipe (April 3, 2024) builds the message in Python as follows:

```python
{
    "role": "user",
    "content": [
        {
            "type": "tool_result",
            "tool_use_id": tool_use.id,
            "content": tool_result,
        }
    ],
}
```

The role is `user`, and the content is a list holding the `tool_result` block. `tool_use` is the block in which Claude requested the tool, and its `id` is copied into `tool_use_id`. The variable `tool_result` holds the string that the calculator function returned.